**Loop engineering: getting started with loops**

"Loop engineering: getting started with loops" is a blog post that serves as a practical guide to designing loops in Claude Code. It spans a range of loop designs, from turn-based loops to goal-based and proactive loops. The post is published at https://claude.com/blog/getting-started-with-loops and is a suggested follow-up for developers who already understand how the Claude Agent SDK's agent loop works.